**Q: I'm new to Anthropic's Small Business plugin. What does a Business Pulse report actually look like from top to bottom?**

The business-pulse skill's output template starts with a title reading "Business Pulse" plus the date, followed by an overall status of green, yellow or red and a one-line summary, such as "Cash healthy, one overdue invoice needs attention." Eight parts then follow in a fixed order:

1. TL;DR
2. Cash & Finance
3. Revenue & Sales
4. Pipeline
5. This Week
6. Watch List
7. #1 Priority
8. Appendix

A part is omitted only when its connector, the link to an outside tool, returned no data.